# The Order of Calls in a Zoom Video SDK Session

The Zoom plugin is a partner-built Claude plugin for planning, building and debugging Zoom integrations, kept in Anthropic's `knowledge-work-plugins` repository on GitHub. Its `video-sdk` skill includes a reference titled "Video SDK Session Lifecycle (Join, Stream, Render, Leave)". That document opens with a diagnosis: many threads reporting "video not showing" or "audio not starting" come from applications that call the SDK's APIs out of order.

A session's lifecycle is the series of stages it passes through from setup to teardown. The reference sets out a canonical order of six steps:

1. Create the client.
2. Call `init`.
3. Call `join`.
4. Get the stream with `getMediaStream`, after the join.
5. Start audio and video, and render based on events.
6. Leave the session and clean up.

The first three steps bring the client into the session. The fourth and fifth deal with media, and the sixth ends the session.

The boundary between steps 3 and 4 receives its own warning. On Web, `client.getMediaStream()` is only valid after `join`, and the reference lists this timing as a common gotcha. A web application that creates the client, runs `init` and then asks for the stream straight away has skipped a required stage, because the call is not yet valid at that point. The reference states this validity rule for the Web platform specifically, while its six-step order also places stream retrieval after the join.